**How include mistakes show up in Zoom Windows SDK builds**

A missing include, or includes in the wrong order, can surface under two different compiler messages. If the header that defines a name `X` is absent, or an SDK header sits ahead of `<cstdint>`, the message pattern is "identifier 'X' is undefined". If the undefined type appears in a method signature, the pattern is "unknown override specifier", and an include problem is the usual cause. The Zoom plugin in Anthropic's knowledge-work-plugins repository maps these patterns in its Windows Meeting SDK build-errors guide.